**Q: I've already got a script that fetches our organization's Compliance Settings from the Claude API's beta endpoint. Now I want to change them. I'm assuming the update goes to the same URL, only with a different HTTP method. Have I got that right?**

Yes. Among the Claude API's beta organization endpoints, reading and updating Compliance Settings share one path, `/v1/organizations/compliance_settings`. The HTTP method decides which operation runs:

```
GET  /v1/organizations/compliance_settings
POST /v1/organizations/compliance_settings
```

The `POST` form is the operation named Update Compliance Settings, and it updates your organization's Compliance Settings. The `GET` form, which your script already calls, is Get Compliance Settings and retrieves them. So for the change you want, keep the path as it is and send the request with `POST`.